The Open work page in Claude for Manufacturing, a private record of dashboards, paused RFQs and sourcing events, can refuse a publish when a newer version exists. The skill then re-reads the page, `install`s it, re-runs only this run's `put` (the `plant_setup.py` command that changes a block) and publishes again. It never forces the publish, and after two refusals it stops and prints the block marked not saved. The words "saved to your Open work page" are used only after `saved` returned `ok: true` in that run. Otherwise the block is printed marked "Not saved to your Open work page: [reason]".